With the holiday menu over, a catering company's developer looks for the permission that lets a cleanup tool erase the seasonal ordering assistant for good. Claude Platform on AWS has no such IAM action. Agents support only archive, not hard delete, so the tool needs `ArchiveAgent`, which authorizes `POST /v1/agents/{id}/archive`.

The same rule shapes the policy for staff who should never alter agents. A deny on `aws-external-anthropic:Delete*` does not block archiving. Shutting every write route under `/v1/agents` means denying three actions together:

```text
CreateAgent    POST /v1/agents
UpdateAgent    POST /v1/agents/{id}
ArchiveAgent   POST /v1/agents/{id}/archive
```

If `ArchiveAgent` is left off that list, staff who were otherwise granted it can still retire the ordering assistant.